A team that wants both timely notice and a lasting log of Anthropic's restrictions and bans on its Claude Platform end customers has to build both itself. Notice comes from repeated checks, because Anthropic doesn't send webhook events when these enforcement actions open or end. The log comes from your own storage, because an ended action is no longer reported on the user profile. In practice, you list your user profiles at regular intervals, store the actions you find, and look for differences from the last run in two fields: `enforcement_status` and `enforcement_actions`.